To improve a meeting-notes summariser on the Claude API, a developer tunes the prompt on its worst-scoring cases and checks a pass rate over 25 cases run twice each. She hopes to detect a 5-point gain.

Her eval has two high-severity flaws, both likely to make the numbers actively misleading. The first is a train/test split selected by score. Low-scoring cases "improve" on re-run by chance alone, which shows up as a healthy train gain with a flat held-out set. The split should be re-drawn at random, stratified by `tags[0]`.

The second is a noise floor larger than the effect sought. The noise floor is the half-width of the paired-difference 95% confidence interval, roughly `1/sqrt(n·R)` for a pass rate with n cases and R reps. At 25 cases × 2 reps it is about ±14 points, well above 5. More reps is the cheapest lever. An audit report leads with both findings.